Some numbers in a study plan rest on firmer ground than others. How heavily each subject is weighted comes from what the student reported as weak and from the record of past sessions, so it can be stated with confidence. How long a topic takes is only general guidance drawn from typical commercial prep-course weightings, and it is labeled an estimate because the student will move at a different pace. This distinction is what Claude is told to apply by the `study-plan` skill in the Law Student plugin of Anthropic's claude-for-legal repository, which regards a plan as "opinion, not doctrine".